A product manager writes a one-sentence request for an AI coding agent and wonders how it could possibly know which screen and which customer she has in mind. Scott Wu, CEO of Cognition, the maker of the AI software engineer Devin, described this gap in a Q&A with Anthropic. He said the bar for an autonomous agent is fundamentally different from the bar for a code-completion tool. In his words, "Users systematically under-specify tasks. They have context the agent doesn't." According to Wu, the agent therefore has to clarify, ask the right questions back, and infer intent correctly. His reason is that a wrong starting point sends the entire trajectory, meaning the agent's whole path through the task, off course.